"Is our older service billed at a different rate?" A moving company's developer hears this from the operations manager, because the estimate generator runs on Claude Opus 4.8 while the newer packing-list tool uses Claude Opus 5. The per-token rates are identical. Each model costs $5 USD per million input tokens and $25 USD per million output tokens, and prompt cache reads on these two models cost $0.50 USD per million tokens.

That gives the company one starting point when it estimates a move of both services to Claude Fable 5.2, which costs $8 USD per million input tokens and $40 USD per million output tokens. The cache read price differs by model, so the $0.50 figure shouldn't be carried over: on Claude Fable 5.2, prompt cache reads are $0.20 USD per million tokens.